When your Git host's name resolves to a private address, the setup on a self-hosted Claude Managed Agents server depends on who controls its DNS records. Records managed by someone else mean referring to the host by IP address, both in the allowed hosts list (`git.allowed_hostnames`) and in each repository URL. Records under your own control let you keep the hostname: allow it as usual, and also enter it, with no port, under `git.private_hostnames`.